**Pointing Claude Code at a gateway**

An organization that runs an LLM gateway, meaning a service between Claude Code and the cloud provider for authentication and routing, has to direct Claude Code to it. This is done with environment variables whose names end in `BASE_URL`, not with the corporate proxy variables `HTTPS_PROXY` and `HTTP_PROXY`. The five gateway variables are `ANTHROPIC_FOUNDRY_BASE_URL`, `ANTHROPIC_VERTEX_BASE_URL`, `ANTHROPIC_AWS_BASE_URL`, `ANTHROPIC_BEDROCK_BASE_URL`, and `ANTHROPIC_BASE_URL`.